**I assumed only admins could install plugins for Claude Tag. Do I really have to file a request every time our channel wants one?**

Not necessarily. An Owner or a Claude Tag admin does configure plugins and skills for Claude Tag, but channel members can also add plugins to their own channel. A plugin is a bundle of one or more skills that teach Claude how to use a tool or follow a process, and members add them from the channel's Configure page. The exception is when an admin has restricted editing to admins. In that case members can't add plugins, and you'll need to ask an Owner or Claude Tag admin to attach the plugin for you.